The trigger in threshold compaction (beta, `compact_20260112` edit) stops a Claude API message thread request even if no summary gets written. The `compaction` block then has `content` equal to `null`, and `stop_reason` is `"compaction"`, or `"refusal"` if safeguards blocked the summary. Since the stop reason varies, search the response content for the block, as in this Python SDK line:

```python
block = next((b for b in response.content if b.type == "compaction"), None)
```